**Q: I'm the Slack admin, not the person setting up Claude Tag on the Claude side. `@Claude connect` gave me a pairing code. What do I do with it, and can it wait until tomorrow?**

It can't wait, because the pairing code expires after 15 minutes. Send it to whoever runs Claude Tag setup in the console, so that they can paste it in while it's still valid. Codes are also single-use. If the console answers "Claim code is invalid, expired, or already used", send `@Claude connect` again in Slack and have the fresh code pasted right away. Given the short window, request the code at a time when the person running setup is ready to enter it.